**Q: My Claude Messages API request ends with a partial assistant message and now gets a 400 on `claude-opus-5-6`. Can I pin an older API version to get that working again?**

No. A trailing `assistant` message is a prefill, and acceptance of a prefill is decided by the model. The API version plays no part. Models fall into two groups:

- Claude 4.5 and earlier models take a prefill, provided the model hasn't been retired on the platform you call. Once a model is retired there, every request to it fails, prefilled or not.
- Every other model, `claude-opus-5-6` included, rejects the prefill with a 400 error.

To stay on `claude-opus-5-6`, finish `messages` with a `user` message and shape the output another way, for example with structured outputs or a format description in the system prompt.